Ingrid, the only engineer at a nonprofit, has decided to run Claude on her organization's repositories through an app that the organization owns. She would like to avoid ticking each permission by hand and possibly missing one.

For Claude Code Action, the recommended and fastest way to create a custom GitHub App is the pre-configured app manifest, which sets all permissions up correctly with a single click. Ingrid downloads the Quick Setup Tool, a file named `create-app.html`, by right-clicking its link and choosing "Save Link As" or "Download Linked File". She then opens the file in her web browser.

Someone working under a personal account clicks "Create App for Personal Account". Since Ingrid's repositories belong to an organization, she enters the organization name and clicks "Create App for Organization". The tool automatically configures all required permissions and submits the manifest.